**Q: What's the smallest thing I can make that counts as an Agent Skill?**

A folder with one file in it, named `SKILL.md`:

```
my-skill/
└── SKILL.md
```

That file is the core of every Agent Skill and the only one that is required. It holds the skill's metadata and its instructions for the agent. Everything else you may have seen in other people's skills, such as `scripts/`, `references/` or `assets/` directories, is optional. You can begin with just the folder and `SKILL.md`, then add supporting resources if the task turns out to need them.